`create-an-asset` and `forecast` are the two retained skills that behave differently in version 2.0 of Anthropic's Sales plugin. `create-an-asset` now builds customer decks, one-pagers and leave-behinds from account data, with no made-up numbers, rather than landing pages or interactive demos. `forecast` now writes a commit, best-case and pipeline narrative instead of best, likely and worst scenarios.